**Pre-commit hooks that cannot run yet after an SDK upgrade**

Pre-commit hooks may be unable to run midway through an upgrade because the new packages are not installed. Clearing that state takes Python 3.10 or later, a regenerated lockfile and an install. All of it starts from the manifest, where the requirement for the `anthropic` Python SDK moves to 1.x while keeping the project's existing pin style. Before writing the pin, check which 1.x releases are published and use the newest:

```bash
pip index versions anthropic
```